An app can bring people into a Zoom meeting by handing out its `join_url` or by embedding the meeting through an SDK, and the guide for picking between them is `use-cases/meeting-links-vs-embedding.md`, titled "Meeting Links vs Embedding". Once embedding is chosen, further guides cover apps generally ("Embed Meetings"), browser-based web apps ("Web SDK Embedding"), Electron desktop applications, and React Native apps using the Meeting SDK. The `zoom-general` skill of the Zoom plugin in the anthropics/knowledge-work-plugins GitHub repository indexes all of them.